**Letting each analyst sign in to an internal tool from Excel**

Priya runs IT for a logistics firm that deployed Claude for Excel through Amazon Bedrock. She wants analysts to reach the shipment-tracking service under their own logins instead of a shared key.

A connector with OAuth sign-in does this. In the Claude for M365 Office add-ins on a third-party platform (Amazon Bedrock, Google Cloud Vertex AI, Microsoft Foundry, or an LLM gateway), connectors are remote MCP servers listed in the `mcp_servers` configuration key or in the Enterprise Admin Console. For every server that offers a "Connect" button, wherever it is listed, the add-in runs the OAuth 2.0 authorization-code grant with PKCE from the browser. Priya's server and its authorization server must support that flow.

An `mcp_servers` entry without `headers` defaults to `discover: true`, so this one shows "Connect":

```json
[{ "url": "https://mcp.example.com/mcp", "label": "Shipments" }]
```